**Limits on the usage-limit pause**

The usage-limit pause for Claude Code dynamic workflows, scripts that orchestrate many subagents, has two numeric conditions. The limit must reset within 24 hours, and a weekly limit can reset further out than that. The run also must not have waited twice already; when it hits the limit a third time, the agent fails. To finish a run whose agents failed at the limit, wait for the reset and ask Claude to relaunch the workflow.